**Seeing each stream event next to the message built so far (TypeScript)**

Some code needs both the individual event from the API and the message as accumulated up to that moment. The Anthropic TypeScript SDK supplies the pair in one callback: a `MessageStreamEvent` first, then a growing `Message` called the snapshot. Event types unfamiliar to the SDK version still reach the callback in the form they arrived, though they leave the snapshot as it was. The callback runs only during streaming, from `message_start` onward, and it is registered on a `MessageStream` under the name `streamEvent`.

```ts
// stream comes from anthropic.messages.stream({ … })
stream.on('streamEvent', (event, snapshot) => {
  console.log(event, snapshot);
});
```